Extra frontmatter fields are not silently dropped when a skill is packaged with `package_skill.py` or uploaded to claude.ai or the Skills API. Suppose a skill written for Claude Code has this autocomplete hint in its `SKILL.md` frontmatter:

```yaml
argument-hint: [issue-number]
```

Since the Agent Skills spec has no such field, packaging or upload stops with a hard error that names the offending key and lists what is permitted: `Unexpected key(s) in SKILL.md frontmatter: argument-hint. Allowed properties are: allowed-tools, compatibility, description, license, metadata, name`.